One setting can authenticate both the Claude SDK and the `ant` CLI to the Claude API without a browser sign-in, since each reads it automatically. Two limits apply. The value lasts just for the shell session in which it was exported, and running CLI examples for Claude Managed Agents (beta) still requires `ant` to be installed. Create an API key, then set the variable `ANTHROPIC_API_KEY`:

```bash
export ANTHROPIC_API_KEY="sk-ant-..."
```